**Q: I've shipped a few Claude integrations already, so I can skip first API calls. Where in Claude Academy's Amazon Bedrock course would I find caching, PDFs and that sort of thing?**

Go to the module named "Features of Claude" in the Claude Academy course "Claude with Amazon Bedrock". It sits right after the Retrieval Augmented Generation module and has six lessons: extended thinking, image support, PDF support, citations, prompt caching, and rules of prompt caching. Caching therefore gets two lessons, one on the feature and a separate one on its rules, while PDF support and image support each have their own. A quiz on features of Claude closes the module.